**Rivet compatibility risks set beside the opening checklist steps**

The rivet-sdk skill of the Zoom plugin, a partner-built Claude plugin kept in the GitHub repository anthropics/knowledge-work-plugins, has a reference file on versioning and compatibility for the `@zoom/rivet` package. It tells developers to use the plugin's standard SDK upgrade workflow (`general/references/sdk-upgrade-workflow.md`), and it adds two lists of its own that can be compared: one describes what can break, and the other describes what to do.

| What can break in an upgrade | Opening steps of the safe upgrade checklist |
|---|---|
| Module and auth behavior drifts across versions | Pin the current and target `@zoom/rivet` versions |
| Type aliases or endpoint wrapper signatures change | Compare TypeDoc module pages for changed constructor options and endpoints |
| Event payload shapes differ for webhook types | Validate the event names and payload fields used by your handlers |
| Receiver behavior changes in Node runtime or Lambda environments | The checklist continues with two revalidation items |

The columns show each list in its own order, and the reference does not formally pair a risk with a step. Some overlap in subject is still visible. The TypeDoc comparison looks at endpoints, and endpoint wrapper signatures appear among the risks. Validating the payload fields that handlers use concerns the same event data whose shape can differ for webhook types. Pinning the current and target versions comes first in the checklist, ahead of the comparison of TypeDoc module pages and the validation of handler event names.